A data scientist tells her IT lead, Marcus, that Claude Code seems to have lost the private notes it kept for her. Marcus wants to see whether the stored copy was wiped or only edited.

The Compliance API records this as `claude_code_user_memory_updated` (object `ClaudeCodeUserMemoryUpdated`), logged when a user's synced private Claude Code memory is updated or deleted on Anthropic servers. Marcus requests those activities:

```
GET /v1/compliance/activities?activity_types[]=claude_code_user_memory_updated
```

If `deleted_all` is true, the user's entire synced memory for that scope was deleted in one request. Two optional counts size the change: `keys_written_count` is the number of memory file paths created or updated, and `keys_deleted_count` is the number of memory file paths removed. A page of results can be shorter than `limit` while `has_more` is `true`, so he keeps paging until `has_more` is `false`.